Before deleting an old billing module, Grace has an agent search a very large repository for leftover references. A result with zero hits is her green light, and she worries that a search which gave up partway would look the same.

The TypeScript Agent SDK gives her a way to tell. The `Grep` tool returns a `GrepOutput` with an optional `timedOut` boolean. When `timedOut` is `true`, the search stopped early and the results may be incomplete, so zero hits proves nothing about the rest of the repository. The field requires Claude Code v2.1.317 or later; the check below is only useful on that version or a newer one.

```typescript
function verdict(output: { numFiles: number; timedOut?: boolean }) {
  if (output.timedOut === true) return "inconclusive: search stopped early";
  return output.numFiles === 0 ? "no files listed" : "references found";
}
```